**Letting Claude see the screen and operate allowed apps**

Claude can view a user's screen and work in the apps that the user permits. The surfaces are Claude Duet for Mac, Chat and Cowork unified, and Claude Code, where it covers the terminal on a Mac and the Code tab in Claude Desktop. Enterprise members on custom roles get this through the role capability named "Computer use (beta)." Since the rollout to organizations is gradual, a given organization may not have it yet.